Anyone wondering which system prompt Claude Haiku 4.5 is given on claude.ai or in the Claude apps can look it up, because Anthropic makes the text public. The published prompt is described as the one used in those products. It appears under Claude Haiku 4.5 in the system prompts release notes of the Claude Platform documentation.